After a long afternoon of reworking a grant proposal in the Claude tab, Priyanka gets a card instead of an answer: `Your context window is full`. Under it she reads `Couldn’t compact this conversation to free up space. Try again, or start a new session.` Her university runs Claude Desktop on third-party (3P) through an LLM gateway, and she asks IT what went wrong.

Claude Desktop shows this card when Claude Code reports `Prompt is too long · automatic compaction failed: …`. The session tried to shorten the conversation by summarizing it, which is called compacting, and the request for that summary failed. The sentence about not being able to compact is the text that the Claude tab adds to the card. IT's next step is to open the gateway's logs and find out why the summary request failed.